**I skipped the policy option. Is the default at least somewhat restrictive?** *I constructed my browser driver with no extra arguments and figured the defaults were safe.*

The default restricts nothing. When you give the browser toolset (beta, in Anthropic's Python and TypeScript SDKs) no URL policy, the SDK checks no URL before calling your driver's `navigate` method. The Claude API doesn't step in either, because it doesn't filter the URLs Claude opens.

To get a check, write a function and pass it as `url_policy` in Python or `urlPolicy` in TypeScript, and have it refuse every URL the task doesn't need. That function examines only `navigate` URLs, so you also need request interception in the driver and egress rules on the container.